**Upgrade, downgrade or hold the rating: how does the earnings-analysis skill decide?**

Step 11 of the skill's workflow, in the earnings-reviewer plugin of Anthropic's financial-services repository, pairs results with guidance. An upgrade is to be considered when results are significantly better than expected and guidance is raised. A downgrade is to be considered when results are significantly worse and guidance is cut. Inline or mixed results usually mean the rating is maintained.

Three more factors are weighed. One is the stock reaction (up, down or flat), another is whether the valuation looks expensive or cheap relative to the new estimates, and the third is whether the asymmetry of risk/reward has shifted. The repository's agents draft work for review by a qualified professional and do not make investment recommendations.